`artifact_app_permissions_enabled` and `artifact_app_full_access_enabled` are two distinct settings update types in the Claude Compliance API activity feed, `GET /v1/compliance/activities`. Each can appear in the `updates` array of a `ClaudeOrganizationSettingsUpdated` activity. The first logs a change to the organization setting that lets installed artifact apps ask members for desktop features, for example notifications and keyboard shortcuts. The second logs a change to the setting that lets those installed apps ask members for full access to their computer.